`github_app_installation_linked` is an activity type in the Claude Compliance API feed at `GET /v1/compliance/activities`, returned as a `GitHubAppInstallationLinked` object. It records that an installation of the Claude GitHub App or the Claude Approvals GitHub App was linked to the organization. An installation here means a GitHub organization or user account on which the App is installed. Once the link exists, the organization's Claude Code features can act on that GitHub account's repositories through the installation.

```
GET /v1/compliance/activities?activity_types[]=github_app_installation_linked
```